Matching by timestamp keeps failing for a developer at a theater ticketing company. Anthropic's feed lists several blocked Claude requests within the same minute, the company's own decision table lists several too, and the script that pairs them up has to guess.

No guessing is needed with Inference hooks, the Claude Enterprise-only feature in which an organization's AI security server gives an allow or deny verdict on each governed request. The server returns a `reference_id` with its verdict, and Anthropic carries that value on the `inference_hooks_request_denied` compliance activity it records in the Activity Feed for every denial. The developer changes the server to store each verdict it returns together with its `reference_id`. The pairing script then reads denials from the Activity Feed and looks up the table row with the same `reference_id`, which yields the matching internal record and whatever detail the company saved in it.